Every call in a fitness coaching app's test run fails with a 400, and the developer concludes that Claude Sonnet 5.5 has rejected her rewritten chat history. The message ends in `block_binding: Extra inputs are not permitted`.

That conclusion is premature. She added `thinking.block_binding`, the object that controls preserved thinking (the check that a replayed `thinking` block matches the conversation before it), but left out its beta header. Today the Claude API answers the field without the header with exactly this 400, and the error does not mean that the check ran. It says nothing about her history.

The request needs this line as well:

```http
anthropic-beta: thinking-binding-controls-2026-08-01
```

With the header present and `prefix_mismatch_behavior` set to `"drop_block"`, enforcement is on, and the response's `input_transformations` array lists any blocks that were dropped.